**Setup failed while correcting an MCP tunnel domain or ID**

A failed run doesn't call for a different procedure: fix the setup error, then run the command again or start the Argo CD sync again. This advice covers Claude Enterprise MCP tunnel installs where the setup component issues the server certificate and is being rerun for a corrected domain or ID (release 3.0.0 or later for a research preview tunnel). That rerun works without a valid setup token, with one exception, which is when you obtained a setup token for the correct tunnel.